Picture a news-summary service that lets Claude Opus 5.6 or Claude Sonnet 5.6 search the web and returns the findings as JSON in a fixed schema. That combination runs, but no citations appear in the JSON. Turning on the citations feature to get them back does not help, since the Claude API answers such a request with a 400. Prefilling the message is ruled out as well. These limits all belong to structured outputs, which are incompatible with both citations and message prefilling.